**So each part of a 3P update is capped at about three sentences and should lean on numbers, if I've understood it?**

That is correct. Anthropic's anthropics/skills repository includes a 3P updates guide in its internal-comms skill, and it limits each of the Progress, Plans and Problems sections to no more than 1–3 sentences that are clear and to the point. The content should be data-driven and should generally include metrics where possible. On tone, the guide asks for writing that is "very matter-of-fact, not super prose-heavy," so a section states what happened, what is planned or what is blocking the team without narrative buildup.